**I fixed a streaming bug in the Anthropic SDK for Python. My understanding is that the test goes in with the existing streaming tests and doesn't get its own file. Correct?**

Yes. The CLAUDE.md of the anthropic-sdk-python repository says streaming cases go in the fixture-based tests under `tests/lib/streaming/`. Those tests work by replaying recorded responses stored in `fixtures/`, and a new streaming case is added among them.

The guide is explicit about the other option: "Don't start a new test file for them." It gives similar advice for changes that add the same support to several methods, where contributors extend one existing test per method instead of adding a file that re-tests everything.